**Briefing: where Claude Mythos models can compact on demand**

*Purpose.* The team wants to trial a Claude Mythos model with on-demand compaction, the beta (`compact-2026-09-04`) in which an application asks for a conversation summary through the Messages API. This briefing compares four routes. The feature has beta status on all of them.

**Claude API.** All four Mythos models are listed: Claude Mythos 5, 5.1, 5.2 and Claude Mythos Preview. The rest of the list is Claude Fable 5, 5.1 and 5.2; Claude Opus 4.6, 4.7, 4.8, 5, 5.5 and 5.6; Claude Sonnet 4.6, 5, 5.5 and 5.6; and Claude Haiku 5.5.

**Claude Platform on AWS.** No Mythos model appears. Every Fable, Opus, Sonnet and Haiku model named above does.

**Amazon Bedrock, Messages API.** Claude Mythos 5 and 5.1 are listed. The other entries are fewer than on the Claude API: Claude Fable 5 and 5.1; Claude Opus 4.7, 4.8, 5 and 5.5; Claude Sonnet 5 and 5.5; and Claude Haiku 5.5.

**Amazon Bedrock (bedrock-runtime).** Claude Mythos 5.1 and 5.2 are listed, while Claude Mythos 5 and Claude Mythos Preview are not. The Fable, Opus, Sonnet and Haiku models match the Claude API's. Access is through the InvokeModel API, and the beta travels in the request body.

| Model | Listed routes among these four |
| --- | --- |
| Claude Mythos Preview | Claude API |
| Claude Mythos 5 | Claude API, Bedrock Messages API |
| Claude Mythos 5.1 | Claude API, both Bedrock routes |
| Claude Mythos 5.2 | Claude API, bedrock-runtime |